**If it doesn't assume a fixed number of days, where does the cash-flow-snapshot skill get its PayPal settlement delay from?**

From the PayPal transaction history itself. In Anthropic's Small Business plugin, the cash-flow-snapshot skill tells Claude to compute the settlement lag from actual `transaction_date` → `completed_date` pairs, that is, the gap between those two dates on each transaction. Claude then uses the computed mean and standard deviation per customer or per transaction type. The skill's gotchas file explains why: PayPal holds funds differently for disputes, new sellers and high-value transactions, so a flat assumption of 1–2 business days makes inflow timing overconfident.